# Denying the call when the guard script can't start

A script meant to stop destructive commands in Claude Code can't inspect anything if it is prevented from running, as happens when Windows Group Policy blocks a PowerShell file. To have the tool call denied in that situation, add one field to the hook handler:

```json
{
  "type": "command",
  "if": "Bash(rm *)",
  "command": "powershell.exe",
  "args": ["-NoProfile", "-ExecutionPolicy", "Bypass", "-File", "${CLAUDE_PROJECT_DIR}/.claude/hooks/block-rm.ps1"],
  "onFailure": "block"
}
```

In a `"Bash|PowerShell"` matcher group with a separate handler for each tool, the PowerShell handler needs the same addition. The field is `onFailure`, with the value `"block"`.